**When validation loss starts to climb**

A rising validation loss during scvi-tools training signals that the model has too much complexity or has been trained for too long. Early stopping is switched on with `model.train(early_stopping=True, early_stopping_patience=10)`. Regularization is added by building `scvi.model.SCVI` with `dropout_rate=0.2`, and complexity is lowered by building it with `n_layers=1`. The name for this pattern is overfitting, and the three remedies are those given in the troubleshooting reference of the scvi-tools skill, part of Anthropic's Bio-Research plugin in the anthropics/knowledge-work-plugins repository.